One recovery routine can serve both older and newer Claude models if it branches at a single point: where the saved text from an interrupted Messages API stream is placed. A Claude 4.6 or later model gets it in a user message that also tells the model to continue from where it left off. A Claude 4.5 or earlier model gets it as the start of an assistant message. Everything around that branch is shared, and the shared strategy is known as capture-and-resume. It does not cover structured outputs or strict tools.